A user who wonders who will read their feedback about Claude gets the answer on screen: responses are sent to their own organization's admins, not to Anthropic. That explanation appears on the survey card, along with the organization's name. Because Claude surveys count as the organization's data, Anthropic's access is limited to what is necessary to operate the service. Surveys are available in beta on Enterprise plans, excluding customers with customer-managed encryption keys (CMEK) for now.